A data engineer has used Claude Code's sandbox to block reads of a huge archive directory, but one subfolder inside it holds schema files that his task needs. Separately, he worries about a chatty background job on a laptop with little free space.

Claude Code 2.1.77 covers both. It added the `allowRead` sandbox filesystem setting, which re-allows read access within `denyRead` regions. He leaves the archive under `denyRead` and names the schema subfolder in `allowRead`, so only that part becomes readable again.

As of the same release, background bash tasks are killed if their output exceeds 5GB. The purpose is to prevent runaway processes from filling the disk.